`anthropic.BetaManagedAgentsAgentParams` identifies a Claude Managed Agents agent by `ID` and `Version` in the Go SDK's beta API, so that a new session is created against that specific version. A pointer to it is placed in the `OfBetaManagedAgentsAgent` field of the session's `Agent` union, with the version wrapped in `anthropic.Int`.

```go
Agent: anthropic.BetaSessionNewParamsAgentUnion{
    OfBetaManagedAgentsAgent: &anthropic.BetaManagedAgentsAgentParams{
        ID:      agent.ID,
        Version: anthropic.Int(agent.Version),
    },
},
```

Check the installed SDK release: in Go SDK 2.16.0 and earlier, the union field is spelled `OfBetaManagedAgentsAgents`, with a final `s`.